**Delete a Vault on Claude Platform on AWS**

Delete a Vault, a beta endpoint, is reached on Claude Platform on AWS through a regional host. The `DELETE` request is signed with AWS SigV4, and the workspace ID is sent in the `anthropic-workspace-id` header alongside the version and beta headers:

```bash
curl https://aws-external-anthropic.$AWS_REGION.api.aws/v1/vaults/$VAULT_ID \
    -X DELETE \
    -H 'anthropic-version: 2026-10-21' \
    -H 'anthropic-beta: managed-agents-2026-04-01' \
    --aws-sigv4 "aws:amz:$AWS_REGION:aws-external-anthropic" \
    --user "$AWS_ACCESS_KEY_ID:$AWS_SECRET_ACCESS_KEY" \
    -H "x-amz-security-token: $AWS_SESSION_TOKEN" \
    -H "anthropic-workspace-id: $ANTHROPIC_AWS_WORKSPACE_ID"
```